**Do not infer Passed from a missing control**

You hold an attestation activity for a control, yet the Security posture endpoint lists no entry for it. The correct report is "not in the response", and `passed` is never acceptable; the Compliance API daily check calls this rule S3. An entry can also be present but not worth comparing. If its `status` reads `not_applicable`, `descriptive`, or `not_evaluated`, pass over it under rule S4, and disregard a `not_evaluated` run entirely for that control.